**Applying Claude Code settings in a GitHub workflow**

Claude Code settings, such as a `permissions.allow` rule that pre-approves built-in tools, can be applied to a workflow run in either of two ways. You can write the JSON inline as a string, or you can point to a JSON file that holds the settings. One input of the Claude Code GitHub Action handles both forms, and a workflow may omit it. It is named `settings` and sits under `with:`:

```yaml
settings: "/path/to/settings.json"
```